System prompts, the standing instructions sent with a Claude API request, are where a production application should state its target response language. An instruction placed there remains stable on every turn of the conversation, which makes it the most reliable location for a language rule. When no language is named, Claude infers which one to use from the conversation itself. An Italian-language banking assistant, for example, would carry "Always respond in Italian" in its system prompt.